**Reference: what your starting release adds to a self-hosted Claude Managed Agents upgrade**

Some upgrade work depends on the release that you are leaving. The thresholds accumulate, so a deployment on 0.14.0 is subject to all three entries below.

**0.17.0 or earlier: two database failures**

The migration or the server fails in either of these cases.

- The migration connects through a pooler in transaction mode. Give it a direct connection in `migrate.database.url` in the server values file on Kubernetes, or in `store.migrate_database_url` on Docker Compose.
- The strings reach different databases. If `store.control_database_url` or `store.listen_database_url` is set, it must point at the same database as `store.database_url`.

**0.15.0 or earlier: Compose layout and names**

This entry concerns Docker Compose deployments with their own added Compose files or mounts. The new release's Compose files sit one level down in `compose`, so relative paths in your files gain a level (`./bin` turns into `../bin`). The server's service changes from `cma-onprem` to `cma-server`. Container paths change too: `/etc/cma-onprem/` is now `/etc/cma-server/`, and `/run/cma-onprem/` is now `/run/cma-server/`. Leave the host path before the first colon of a `volumes:` line unrenamed, or Docker mounts an empty directory.

A rollback to one of these releases reverses the service name, so commands address `cma-onprem` again.

**0.14.0 or earlier: the admin command**

When you roll back this far, `cma-server-admin` is named `cma-onprem-admin`.

Unless a step says otherwise, do this work while the old release is still running and edit only the new release's files.